**Q: We run things on both AWS and Google Cloud, and one of our Google services sits behind Identity-Aware Proxy. I'm a bit lost on which credential type Claude Tag wants for each.**

Claude Tag custom connectors have three credential types for these clouds. Use **AWS SigV4** for AWS service endpoints; it signs requests with an access key pair. For Google Cloud APIs, choose **GCP access token (with Service Account Key)**, which works from a service-account JSON key. Google Workspace services such as Drive and Calendar use that same type.

The service behind Identity-Aware Proxy has its own type, **GCP IAP (with Service Account Key)**. You select the type under **Credential type** after choosing **Custom connector** at the bottom of the **Add a connector** list.